**I'm new to the Anthropic SDK and noticed it supports middleware. What would I realistically put in there?**

Put in the work that applies across many requests instead of belonging to one feature of your app. These are called cross-cutting concerns. Middleware is code that the Anthropic SDK runs before a request goes out and after its response arrives, which suits four common jobs:

- **Logging:** record the outgoing request and the response that comes back.
- **Custom retries:** apply your own logic for sending a request again.
- **Request annotation:** add information to a request before it is sent.
- **Fallback for declined requests:** send a request that Claude declined to a fallback model.

For the last job, the SDK includes a built-in refusal-fallback middleware for requests made through `client.beta.messages` (the Python spelling).